**Q: Steps for manually testing a new slash command with debug output?**

The command-development skill's testing guide (plugin-dev plugin, Anthropic's claude-plugins-official repository) gives five steps. Start Claude Code in debug mode, then look for your command in the `/help` list. Invoke it with no arguments and check for a reasonable error or behavior. Invoke it again with valid arguments and verify that it behaves as expected. Finally, follow the debug log and look for errors or warnings.

```bash
# 1. Start Claude Code
claude --debug

# 2. Check command appears in help
> /help

# 3. Invoke command without arguments
> /my-command

# 4. Invoke with valid arguments
> /my-command arg1 arg2

# 5. Check debug logs
tail -f ~/.claude/debug-logs/latest
```